**Q: Our backend isn't written in Python. Does that rule out Anthropic's customer support agent example for Claude?**

No. Only the chat interface depends on Python. That interface is a Streamlit app, and Streamlit is a Python framework, so it is shown in Python alone. It lives in `app.py`, where a `main()` function sets up the chat page, and you start it from a terminal:

```bash
streamlit run app.py
```

The piece you can port to any language is the `ChatBot` class, which wraps the interactions with the Anthropic SDK. It has two main methods: one calls the Claude API to generate a message, and the other processes each incoming user input. Reimplement that class in your own language and connect it to your own front end.